On Monday the unchanged meeting-notes summarizer scored well, and on the next two identical runs it scored far lower and then higher again. Its developer has just edited the Claude prompt, seen a bump, and wants to keep the edit.

The bump proves nothing yet. In a hillclimb, where a Claude-powered app is changed and rerun against a fixed eval, the baseline is the starting version and a rep is one repeated run. If the baseline's per-rep scores swing widely, a "win" is indistinguishable from variance. There are two remedies: raise the number of reps, or pick a calmer slice of the eval whose scores are steadier at small rep counts. Either is better than chasing noise. Low run-to-run variance is one of the properties to look for whenever there is a choice of eval to climb on.